On the launch checklist for a landscaping company's quote generator, one line is still open: confirm which bucket receives the records that the team itself will read and review.

In Enterprise Frontier Safeguards (EFS, in beta) on Claude Platform on AWS, those records are Transcripts and Safety Cases. Anthropic sends them to the bucket picked under **Safety Case and Transcript storage**, and reviewing Safety Cases is your team's job because Anthropic Human Review is always off with EFS.

To confirm the destination, open the Workspaces page in the Claude Console (`https://platform.claude.com/settings/workspaces`) and select the workspace. Under **Data retention**, read the **Cases, transcripts** entry. It should show the bucket that you picked.

If the entry is missing or names another bucket, contact your Anthropic account team before sending real traffic. If it reads **Not copied to your storage**, select the bucket on the workspace's Data retention page and click **Save**.